The gap found most often in commerce-agent eval suites is the missing negative case, according to Ali Shazal and Matthew Koen. A suite that checks when the agent "should refuse" also needs a case where it "should serve," and one that checks when it "should ask" needs a matching case where it "should just do it." Pairing each positive case with its opposite covers wanted and unwanted behavior alike. The recommendation comes from their Anthropic article of September 2, 2026, "A guide to the anatomy of effective commerce agents."